Anthropic's key keeps encrypting some Claude Enterprise MCP tunnel data even when an organization uses customer-managed encryption keys. Three kinds of data stay under it: the names of the tunnel's tokens, certificate fingerprints, and connector URLs. The MCP requests and responses that cross the tunnel are handled separately. Their encryption follows the key coverage of whichever Claude product sends them.